**Q: One of our APIs has method names like `resource:action` in the path, and the Claude Tag gateway sample rejects them. I believe we're allowed to relax that for our deployment. Is that so?**

Yes, with a condition. The README of anthropics/claude-tag-wif-gateway-sample acknowledges that some APIs legitimately use ":" in paths. For such a service, remove `":"` from the rejection list in the function `sanitize_downstream_path` in `gateway/main.py`.

The colon is on that list because Windows/IIS-style servers strip it with the rest of an NTFS alternate data stream suffix, which can turn a path back into a traversal sequence. By removing it you accept the traversal risk on any upstream that strips a colon suffix. Loosen the check only when no such server can sit behind the gateway.